Rahul is designing the waiting screen for a tutoring app in which teachers click a button and get a worksheet, a gradebook or a short slide deck from Claude. He needs to tell them how long to expect to wait.

The files come from Claude Skills, beta packages of instructions and code such as `xlsx`, `pptx` and `pdf`, called through the Claude API. Producing a document involves code execution and file creation, which takes time. The Claude Cookbook Skills tutorial of October 14, 2025, a Python notebook whose default model is `claude-sonnet-4-6`, observed these durations:

- Excel files with charts and formatting: about 2 minutes
- Simple 2-slide PowerPoint presentations with charts: about 1-2 minutes
- Simple PDF documents: about 40-60 seconds

These are observed times, and very complex documents may take longer, so Rahul's message should give a range and allow for overruns.